An engineer behind a customer support chatbot has wrapped every Claude API call in an error handler and relies on automatic retries for anything that fails. The dashboard shows no failures, yet some customers report that the bot replied with nothing.

The wrapper can miss these cases because a refusal isn't an HTTP error. A refusal is the response that the Claude API returns when a safety classifier, a check on requests and responses, declines a request. Its HTTP status is still 200, so error handlers never fire and automatic retries never start.

The chatbot has to detect the refusal in its own code, on the success path. With the Python SDK, after `client.messages.create(...)` returns a `response`, the test is:

```python
if response.stop_reason == "refusal":
    print("This request was declined.")
```

Refusals also need their own count in monitoring, because error rates don't include them.